Before adding an MCP server to Claude Code, decide who needs its tools and where. If only you need them but in every project you open, the entry belongs in `~/.claude.json` in your home folder, which `--scope user` selects. If everyone who clones the repository needs them, the entry belongs in `.mcp.json` in the project's root folder, which `--scope project` selects. If you need them in just one project, the default `local` fits; it writes to `~/.claude.json` under that project's path. All three are values of the `--scope` option on `claude mcp add`.

```bash
claude mcp add --scope user rooms -- \
  uvx --from "mcp[cli]==2.4.0" mcp run /path/to/server.py
```